`egress.cmaServer` is the setting in `cma-values.yaml` that opens the network path to your self-hosted Claude Managed Agents servers on Kubernetes. It belongs to the `cma-sandboxes` Helm chart. The `pods` key selects the server pods by namespace, `cma-server`, and by the label `anthropic.com/role: server`, while `port` gives the server's port, 8400.

```yaml
egress:
  cmaServer:
    pods:
      namespace: cma-server
      matchLabels:
        anthropic.com/role: server
    port: 8400
```